**Effort estimate: porting a first-party Rust application to Claude Platform on AWS**

How much of an application written for the first-party Claude API must change to run on Claude Platform on AWS? Because Anthropic operates both, the API surface matches with same-day parity, subject to per-feature exceptions that should be checked for the features in use. The work falls into three groups.

**Small: client setup.** Run `cargo add anthropic --features aws` and build the client from the environment:

```rust
let client = anthropic::platforms::aws::Client::from_env()?;
```

Set `AWS_REGION` and `ANTHROPIC_AWS_WORKSPACE_ID`, the ID of the Claude workspace that requests are routed to. Both are mandatory, and construction fails without them.

**None: request code.** The client is used like the first-party one, and model IDs such as `claude-sonnet-5-6` remain as they are.

**Variable: Managed Agents.** Only three things differ, so the estimate depends on three questions.

| Question | If yes |
|---|---|
| Do sessions run long with no user events? | Plan for reauthentication after at most 6 hours of autonomous running. |
| Do sessions on self-hosted environments attach memory stores? | Redesign, since that combination isn't available. |
| Are there self-hosted workers? | Switch them to AWS-based authentication. |

Reserve some time for access control as well. Calls are governed by AWS IAM, so the principal (the AWS identity making the call) needs the required IAM actions. A 403 during testing means the request did reach the server, which points to a missing IAM action on that principal or to a wrong workspace ID.